**Minimum cacheable prompt across six models**

The minimum cacheable prompt is the length that a prompt must reach before prompt caching can apply to it.

| Model | Minimum (tokens) |
| --- | --- |
| Claude Sonnet 5.6 | 512 |
| Claude Sonnet 5, Sonnet 4.6, Sonnet 4.5, Sonnet 4 | 1,024 |
| Claude Haiku 4.5 | 4,096 |

Migrating from any of the older models listed to Claude Sonnet 5.6 makes shorter prompts eligible for caching.